**Q: So my Zoom webhook handler should expect repeat deliveries and filter them out itself. Have I got that right, and what do I compare?**

You have it right. Zoom retries delivery, so the same event can reach your endpoint more than once. The Zoom plugin's webhooks troubleshooting guide, in Anthropic's knowledge-work-plugins repository, says to make handlers idempotent, meaning that handling an event again has the same effect as handling it once.

Its method is to deduplicate by event ID or timestamp plus payload identifiers, so you compare those values to recognize an event that you have already processed. The guide lists this alongside its other fix for duplicates: acknowledge the delivery as soon as possible, then enqueue the work.